**Test plan: four integration tests for a Claude API model router with preserved thinking**

With preserved thinking, a Claude `thinking` block carries a `signature` recording the model that wrote it, the conversation before it and the previous thinking block. When the block is replayed, the Claude API runs a *model check* (can this model read the block?) and then a *prefix check* (is the earlier conversation unchanged?). These tests cover a router that sends most turns to Claude Fable 5.1 and some to an older model.

**Test 1: one history for every route.** Build the request for each model from one stored conversation and assert that the `messages` arrays are equal. Allow a single difference: for a model that rejects `role: "system"` messages, those messages are left out.

**Test 2: thinking survives the switch.** Count the blocks of `type == "thinking"` before and after a route change and fail if any are missing. Filtering thinking on a switch causes breaks of its own, so the router must never do it.

**Test 3: run the full round trip.** Send a Claude Fable 5.1 turn, downgrade for one turn, then return to Claude Fable 5.1. Stopping after the downgrade proves little, because an edit made there (a re-rendered prompt, a re-rendered tool list, stripped thinking) is reported only on the next Claude Fable 5.1 turn. Put the assertions on the third request.

**Test 4: confirm offline diffs with live calls.** If each model has its own system prompt, comparing two consecutive requests is unreliable in both directions. The diff can flag a pair that the API accepts, and it can pass a pair that the API rejects. Send such pairs to the API and let its response decide whether the test passes.